Farid, a freelance developer, copied a workflow example that expects an API key, but the credential he has on hand is an OAuth token. He needs to know whether the step can sign in with that.

It can. The Claude Code Base Action, which runs Claude Code inside GitHub Actions, accepts an API key through `anthropic_api_key: ${{ secrets.ANTHROPIC_API_KEY }}`, or an OAuth token instead through `claude_code_oauth_token`. In the README's examples, both values are read from the workflow's secrets. Farid stores his token as `CLAUDE_CODE_OAUTH_TOKEN` and replaces the API key line:

```yaml
- name: Run Claude Code with OAuth token
  uses: anthropics/claude-code-base-action@beta
  with:
    prompt: "Update dependencies"
    claude_args: '--allowedTools "Bash(git:*),Read,Glob,Grep"'
    claude_code_oauth_token: ${{ secrets.CLAUDE_CODE_OAUTH_TOKEN }}
```

The `prompt` and `claude_args` lines keep the same shape as in the examples that use an API key.